After tidying up old sessions on Friday, a robotics graduate student finds that several of his nightly Claude runs, which had finished fine, now say "Cancelled". He starts rewriting the prompt, convinced he broke something.

He can leave the prompt alone. In a Claude Code cloud scheduled task (research preview), **Cancelled** means the run didn't fail and its session was archived. Archiving the session of a run that succeeded changes that run to **Cancelled**, which is what his cleanup did, and nothing in the task needs to change.

**Failed** is a different status, shown as **Error** at the end of the row under **History**. It means the session didn't finish normally: for example, it stopped unexpectedly, ended on an error, or was archived before the run started. For those runs he clicks through and reads the transcript, since the status only says how the session ended.